A chief operating officer at a chain of shoe stores has budget for a first AI project and a list of twenty ideas from department heads. She wants a principle for picking one.

Anthropic's Enterprise AI Transformation Guide for Retail addresses this in Step 2, titled "Launch a pilot." A pilot is a limited first project. The guide advises choosing pilots that showcase AI's versatility across functions, starting with applications that minimize risk while maximizing learning, and creating momentum for enterprise-wide adoption. The risk it names specifically is risk to brand reputation and customer satisfaction.

To apply this, she would check each idea against both business objectives and customer experience priorities, as the guide suggests, and favor those with the greatest impact for the least risk. The guide says successful retail pilots deliver quick wins, build organizational capability and demonstrate clear ROI.